**Cleaning up a Mac that has two Claude Desktop profiles**

If a Mac carries Claude Desktop settings both for a single user account and for the whole computer, consolidate them. Move over any keys from the per-account user profile that are still wanted, then take that profile off the device. The intended end state for an MDM deployment is a full configuration in one place on every Mac: a single computer-wide machine profile.